**Briefing: constraints to know before building on Claude Managed Agents**

Claude Managed Agents is Anthropic's hosted agent harness, in beta, in which Anthropic runs the agent loop, the tools and a sandboxed Linux container. The file cma-primitives.md in the anthropics/launch-your-agent repository, written from a read of the docs on 2026-06-14 and refreshed on 2026-09-21, records several constraints. It says the live public docs win wherever the two disagree.

**Scheduling.** No outside scheduler is required. A scheduled deployment, which starts sessions on a recurring schedule, is created with `POST /v1/deployments` and takes a cron expression and a timezone. Its documentation is at `/managed-agents/scheduled-deployments`. The file's author noted that the `/deployments` docs path returned a 404, which misled their first pass.

**Spending.** Caps attach to sessions, not to agents. A session, meaning one running instance of an agent, can carry a `budget` that is a hard cap on its list cost. A deployment applies its `budget` to each run separately. Nothing totals spend across an agent or a deployment, although organization and workspace spend limits set in the Console still apply on top.

**Data handling.** The service is stateful by design, so it is eligible for neither Zero Data Retention (ZDR) nor HIPAA coverage.

**Mid-session system messages.** Sending a `system.message` event partway through a session works only on a short list of newer models.

**Notifications.** Unattended deployments need not be polled or streamed. Webhooks, documented at `/managed-agents/webhooks`, cover lifecycle events for sessions, vaults, agents, deployments, deployment runs, environments and memory stores.